**How did the browser end up on a domain I never allowed?** *Claude clicked a link on an approved page, landed somewhere off my list, and my policy function was never called.*

That is how the policy is scoped. In the browser toolset (beta, in Anthropic's Python and TypeScript SDKs), the SDK calls your URL policy (`url_policy` or `urlPolicy`) only when `navigate` targets a URL. It skips `"back"`, `"forward"`, and `"reload"`. Clicked links, submitted forms, redirects, and requests a page makes on its own never pass through the policy, and only your driver, the code operating the browser, sees them. Check them in the driver's request interception with the same rules, and add egress rules on the container.